An incident-response consultancy saves long investigation chats with Claude Mythos 5.2 in a database. An analyst later resumes one from a different, unrelated account, and the model continues without the reasoning it had built up earlier.

The saved chats include thinking blocks, the parts of a response that carry the model's reasoning. The API drops Claude Mythos 5.2 thinking blocks that were produced by another account, so a replay through an unrelated account loses them.

To keep the reasoning, replay each stored conversation through the account that produced it, or through an account linked to that one. A practical approach for the consultancy is to record the originating account beside each saved conversation and route the resumed session by that record. This check belongs on the list when migrating from `claude-mythos-5-1` to `claude-mythos-5-2`.